An AI governance counsel spent months getting leadership to agree on which uses of AI the company allows and which it will never allow. Her worry about an assistant is that it will replace those decisions with its own general opinions.

The use-case-triage skill in the ai-governance-legal plugin, from Anthropic's claude-for-legal repository, is written against that. It tells Claude to read the practice profile before triaging:

```
~/.claude/plugins/config/claude-for-legal/ai-governance-legal/CLAUDE.md
```

Claude is to confirm that the use case registry in that file is populated. If it is not, the instruction is to stop and direct the user to setup. The skill treats the registry and the red lines recorded there as authoritative, and gives its reason: "Generic AI ethics reasoning is not a substitute for what this company has actually decided."